**My team keeps asking me to switch on channels for Claude Code. Where's the toggle, and is there a way to do it without the web UI?**

You have two routes. On claude.ai, go to **Organization settings > Claude Code > Channels**, which requires the Owner role. Alternatively, set `channelsEnabled` to `true` in managed settings:

```json
{
  "channelsEnabled": true
}
```

Either route enables channels, the research preview feature in which an MCP server pushes messages, alerts, and webhooks into a running Claude Code session. Enabling them doesn't start anything automatically. Each user in your organization then opts channel servers into individual sessions with the `--channels` flag.